**`failed` task status (MCP Tasks extension)**

`failed` marks a task whose request ran into a JSON-RPC error during execution. It is one of five task statuses in SEP-2663, the Model Context Protocol (MCP) Tasks Extension proposal created 2026-04-27, where a task tracks a request that the server processes asynchronously. A task in this state includes an `error` field holding the JSON-RPC error details. The status MUST NOT be used for errors that are not JSON-RPC errors. SEP-2663 has Final status and preserves the design as accepted, with the current specification as the authority.